Before leaving the defaults in place on a self-hosted Claude Managed Agents server, decide whether code that an agent wrote may run without a sandbox. One piece of such code, and only one, runs in the server's own process. Its interpreter denies access to credentials, environment variables, files, other programs, other sessions and the network, yet nothing sandboxes that interpreter. This code is the script of dynamic workflows, a beta feature that should stay enabled only where the organization accepts this arrangement.